**Does a follow-up question break the cache when thinking is on?**

A user types a new question after several tool calls, and thinking is enabled. On the Claude API the messages cache stays valid for that non-tool-result message if the model is Claude Haiku 5.5, Sonnet 4.6 or later, Opus 4.5 or later (which covers Opus 5.6), Mythos Preview, Mythos 5, 5.1 or 5.2, or Fable 5, 5.1 or 5.2. What makes this work is that those models preserve thinking blocks from previous turns by default. Turning thinking on or off between requests is a separate matter and invalidates the messages cache on all models.